**Worked example: the first pass after earnings**

Hedge funds are one of the audiences for Anthropic's guide "The AI investment firm", along with systematic managers, market makers, digital-asset firms, private equity and private credit firms, venture capital firms, wealth managers, and financial advisors. A hypothetical hedge fund can illustrate the guide's argument about routine work.

Suppose a company that the fund covers reports earnings, and an analyst's model needs updating. The guide names this task, along with reconciling positions and cash, as an example of routine work that consumes time.

1. The analyst identifies the model update as work she wants to hand off.
2. An embedded AI engineer builds an agent for it. The guide describes this role as an engineer who sits with the investment teams and builds agents for the work analysts want to hand off.
3. Claude takes the first pass on the update. The firm has assigned owners for the skills Claude follows and for the evals that test its work, another kind of role the guide says firms add.
4. The analyst has more time available. In the guide's argument, people in this position can spend more of it on decisions that determine returns and on carrying those decisions out.

Neither the embedded engineer nor the owners of skills and evals are roles such firms needed before, according to the guide.